The tvOS and visionOS simulator runtimes are Xcode components that the iOS Simulator pane in Claude Code Desktop needs for testing on devices other than iPhone and iPad. The tvOS runtime is required for an Apple TV simulator, and the visionOS runtime is required for an Apple Vision Pro simulator. Whichever one is missing can be downloaded from Xcode's Components settings. The pane is in public beta on macOS, and testing these apps also calls for Claude Desktop v18.35363.0 or later.